`trade-study-report`, in Anthropic's Claude for Manufacturing plugin, writes its decision memo in the plant's own memo template where the `onboarding` skill captured one. When that template is not available, the skill tells Claude to fall back to prior trade studies for format, failing that to a neutral memo structure, and to say which was used, because the gaps list from `onboarding` promises exactly this degradation. If prior trade studies are also unavailable, it uses a neutral memo structure and says the plant's own format was not available.